Sessions of Claude Code, Anthropic's agentic coding tool, that run with OpenTelemetry tracing turned on gained access to a feature in release 2.1.333. The feature issues tool calls from code, and every one of those calls now receives trace spans of its own. The changelog names the feature that was opened to traced sessions as Code Mode.